**Setup for the orchestrator-workers recipe**

The Claude Cookbook orchestrator-workers recipe of December 19, 2024, which has a central LLM delegate subtasks to worker LLMs, runs on Python 3.9 or higher. It also needs the `anthropic` Python package installed with pip and an Anthropic API key stored in the `ANTHROPIC_API_KEY` environment variable.

```bash
pip install anthropic
export ANTHROPIC_API_KEY='your-key'
```